A developer behind a database-training portal wants very long tutorials to be continuable if they stop early, and he plans to manage the follow-up requests himself. He needs to know what the opening request should contain.

For Resumable Messages, a beta on the Claude API, the first request of a turn carries the `resumption-2026-10-08` beta header, the user message, and a `resumption` parameter of type `enabled`. It has no token. In the Python SDK:

```python
import anthropic

client = anthropic.Anthropic()

with client.beta.messages.stream(
    model="claude-opus-5-6",
    max_tokens=32768,
    messages=[{"role": "user", "content": "Write a 20,000-word guide to SQL indexes."}],
    resumption={"type": "enabled"},
    betas=["resumption-2026-10-08"],
) as stream:
    response = stream.get_final_message()

print(response.stop_details)
```

The `betas` argument supplies the header. If the tutorial pauses, `stop_details` is where he looks for the resumption token, which a later request sends back so that Claude continues the turn.